**Which server tool is exempt from the match-before-run rule?**

A call has to match its schema before the Claude API runs a strict server tool on it. The rule belongs to strict tool use, in which `strict: true` on a tool definition enforces JSON Schema compliance on Claude's tool inputs. One server tool falls outside the rule, so you can't assume that it runs only on matching calls. That tool is code execution.